# Environment Inspection in Agents Built with the Claude API

An agent is a program in which Claude takes actions through tools in order to finish a task. Environment inspection means giving Claude a way to observe and understand what those actions produced. Developers who build agents on the Claude API often overlook it, yet Claude operates blindly, and it works effectively only when it can see the results of what it did.

## Computer use as the model case

In computer use, Claude operates a user interface through a computer tool. After each action, such as typing text or clicking a button, Claude immediately receives a screenshot that shows what happened. This feedback is essential to the feature and is not an optional extra.

One click can have many outcomes. It might navigate to a new page, open a menu, or set off some other change. If no image came back, Claude could not tell whether the click succeeded, and it would not know what state the environment was now in.

## What inspection improves

Four things get better when Claude can inspect its environment:

1. **Progress tracking.** Claude can gauge how close it is to completing the task.
2. **Error handling.** Unexpected results can be detected and then corrected.
3. **Quality assurance.** Output can be verified before the task is considered complete.
4. **Adaptive behavior.** Claude can adjust its approach according to what it observes.

A screenshot returned after a click shows these at small scale. If the image reveals a menu where Claude expected a new page, the unexpected result has been detected, and Claude can choose a different next action.